**`EnableLocalRecordingConvertProgressBarDialog(false)`**

`EnableLocalRecordingConvertProgressBarDialog(false)` is a prerequisite for the `onRecording2MP4Done()` callback in the Zoom Meeting SDK for Windows, and it has to be called before the meeting starts. That callback reports that conversion of a local recording to MP4 has completed and provides the file's exact path. The requirement appears as the "MP4 callback" pitfall in the local-recording guide of the partner-built Zoom plugin, in Anthropic's knowledge-work-plugins repository.